**Human graders**

Human graders are people who manually review and score model outputs during prompt evaluation. Of the three grader types covered in Claude Academy's course on Claude with Google Cloud's Vertex AI (code, model and human), they provide the most flexibility, because a person can evaluate a response against any criteria imaginable. The approach has significant downsides: the grading process is time-consuming and tedious.